With Claude Opus 4.8, generic design instructions usually fail to produce variety. The model has a default house style of warm cream backgrounds, serif display type and a terracotta/amber accent, and that default is persistent. A broad request such as "don't use cream" or "make it clean and minimal" tends to move the output onto a different fixed palette. The cream may be gone, yet the designs tend to share the new palette just as they shared the old one.